**How do I get live events from a Claude Managed Agents session in Go?**

*I've created a session and I want to watch what the agent does as it happens. What's the call?*

Call `StreamEvents` on `client.Beta.Sessions.Events`. It opens a server-sent events (SSE) stream for one session, identified by the session ID. Claude Managed Agents lives under the `Beta` namespace of the Go SDK (`github.com/anthropics/anthropic-sdk-go/v2`), and the method takes a context, the ID and a params struct that can be empty:

```go
stream := client.Beta.Sessions.Events.StreamEvents(ctx, session.ID, anthropic.BetaSessionEventStreamParams{})
defer stream.Close()
```

The call returns just the stream value. Put `defer stream.Close()` on the very next line, so the stream gets closed when your function returns. After that, read events one at a time with `stream.Next()` and `stream.Current()`.